**Does the search run before the request or during it?**

The timing of retrieval decides how to deliver citable content on the Claude Messages API. When the lookup has to happen live, with Claude calling a search as the conversation needs it, a custom tool should return the `search_result` blocks; this is tool-based search, or Method 1, the fit for dynamic RAG (Retrieval-Augmented Generation). When the application holds the passages before it sends anything, it can place the blocks in the user message itself; this is top-level search, or Method 2. That second route is unavailable in Managed Agents.